`/resume` and `/claude-api` are examples of local-only commands in Claude Code. In a Remote Control session, which connects claude.ai/code or the Claude mobile app to Claude Code on your machine, typing them from mobile or web doesn't work. For `/claude-api`, the restriction covers only the typed command: Claude can still load the `/claude-api` skill automatically in a session driven from those surfaces.